An application built on Claude Managed Agents may need to know how a large background task is going, for example a review of hundreds of documents split across many agents. The client can do this by following the states and events of that task's execution. With dynamic workflows (beta) on a self-hosted server, the execution in question, in which the server runs a script that the agent wrote, is called a workflow run.